`summary.test` is the headline result in a hillclimb eval report for Claude Platform. It is an optional `SplitScore` in `state.json`, and the report displays it with confidence interval (CI) bars. Its siblings `summary.val` and `summary.train` are computed over the same metric, whose id is stored in `summary.headline_metric`. That id also titles the report's score-by-split chart.